Claude Code sees the whole project and can work across it, unlike inline code assistants that only see the current file. Asked to "fix the authentication bug," it searches for the relevant files and reads several of them to understand the context. It then makes coordinated edits across those files and runs tests to verify the fix. Claude Code commits the changes if the user asks it to.